**Q: Which container images does the MCP tunnel Docker setup run, and are the versions fixed?**

The `docker-compose.yaml` produced by the `/create-docker-mcp-tunnel` command (mcp-tunnels plugin) pins its two core images by digest. Anthropic's proxy comes from `us-docker.pkg.dev/anthropic-public-registry/images/mcp-proxy`, and the tunnel agent comes from `cloudflare/cloudflared`. The proxy starts with `-config /etc/mcp-proxy/config.yaml`, and both its config file and the `./data` directory holding the certificates are mounted read-only (`:ro`):

```yaml
  mcp-proxy:
    image: us-docker.pkg.dev/anthropic-public-registry/images/mcp-proxy@sha256:6b9adedbf2763143ec72f106ecaf0ce7fd3294e89b208f54a1db97a33d14c5ba
    command: ["-config", "/etc/mcp-proxy/config.yaml"]
    volumes:
      - ./config/mcp-proxy.yaml:/etc/mcp-proxy/config.yaml:ro
      - ./data:/data:ro
    restart: unless-stopped
```

The agent's image line is:

```yaml
    image: cloudflare/cloudflared@sha256:6b599ca3e974349ead3286d178da61d291961182ec3fe9c505e1dd02c8ac31b0
```